When should an application send a user back to authorize an MCP server again? With Claude Managed Agents vaults (beta), the moment comes when the OAuth grant behind an `mcp_oauth` credential no longer exists, or when the OAuth server refuses the refresh with a 4xx response. The diagnostic operation `mcp_oauth_validate` reports either condition through its top-level `status` field, which it sets to `"invalid"`. A 429 is the exception among 4xx codes: it counts as transient and produces `"unknown"`.